**Where a tear sheet's sections and page length defaults are defined**

The sections of a tear sheet, the plan for querying its data, its formatting guidance and its default page length all live in a per-audience file. A Corp Dev sheet draws on `references/corp-dev.md`, a Sales / BD sheet on `references/sales-bd.md`, an IB / M&A sheet on `references/ib-ma.md`, and an Equity Research sheet on `references/equity-research.md`. Reading the right one is the second workflow step that the tear-sheet skill in S&P Global's plugin, kept in the anthropics/financial-services repository, sets for Claude.